# Troubleshooting: `ui/open-link` in an MCP App doesn't behave as expected

An MCP App is an app that a connector embeds in Claude, and `ui/open-link` is the request it sends to open an external link. Connectors in the Connectors Directory can allowlist destinations so that Claude's **Open external link** modal is skipped.

**The modal appears during development.** An allowlist is available only to connectors published in the directory. If the app is running as a custom connector or a locally configured server, as happens in development and in self-hosted deployments, it can't declare one, so expect the modal for web links.

**The modal appears for a site you just added.** Web destinations that are missing from the allowlist, or that were added since your last published directory update, still get the modal.

**The modal appears for a listed site.** Look at what triggered the request. Claude bypasses the modal only after a real user gesture, such as a button click. Requests fired programmatically, on a timer, or after the browser's activation window has expired don't qualify. In that case the click on the modal provides the gesture that the browser needs before it opens a new tab.

**The request failed and no modal was shown.** On the web and in Claude Desktop, Claude can refuse `ui/open-link` outright while an approval request is waiting. The result carries `isError: true`.

**The request succeeded but the user saw no tab.** A request that bypasses the modal resolves successfully as soon as the open is attempted. The response doesn't report whether the browser really opened the tab.

Since several of these cases persist even with a correct allowlist, build the app to stay usable whenever the modal shows.